A retired bus driver is taking his grandchildren to Europe. He wants to see famous monuments, one grandchild cares mostly about eating, and the other wants to be outdoors doing something active. He asks whether a single travel add-on for Claude could cover such different tastes.

GetYourGuide's listing in the Claude marketplace claims that range. It says travelers can explore experiences across "culture, food, adventure, nature, and more", which touches each person's interest. The listing also describes a span from iconic landmarks, naming the Colosseum and the Eiffel Tower as examples, to what it calls "hidden local gems". These are GetYourGuide's own descriptions of its offering. To try the plugin, he visits the GetYourGuide page on claude.com and uses the "Add to Claude" link.